**Troubleshooting guide: failed requests and sandboxes that do not start (Claude Managed Agents on Amazon Bedrock)**

*Create Session returned a 400 error.* Check the sandbox resources against the agent's tools. In the Claude Managed Agents beta API for Amazon Bedrock, a session created with any resource type besides `memory_store` needs an agent with the `read` tool enabled, and the create-session request fails with a 400 when that tool is missing.

*Send Events did not start a sandbox.* Look at what the request contained. `POST /anthropic/v1/sessions/{session_id}/events` tries to start the session's sandbox when none is running, but not when `user.interrupt` events are the only thing in the request.

*Send Events succeeded, yet the sandbox is not up.* This is possible in a session that has an `s3_mount` or `s3_object` resource, because the request there does not wait for the sandbox and succeeds whether or not it starts. Read the session's `session.error` events for the reason. In such a session they report a mount or copy that failed, or a `working_directory` that cannot be created, and they can report other causes too.

*Should the messages be sent again?* In a session with an `s3_mount` or `s3_object` resource, no. Messages that the session accepted are kept when the sandbox does not start, so resending them is the wrong step.

*Send Events itself failed.* If the session has neither an S3 resource nor an S3 skills folder, a sandbox that did not start is a possible cause. In that configuration the request can wait for the sandbox and can fail when it does not start.